**Decision record: why Super Teacher chose Claude**

This record sets out how Super Teacher, an AI tutoring platform for elementary schools, selected an AI model, as told in Anthropic's case study on the company.

**Requirement.** The team needed to produce engaging lessons and interactive games rapidly. Its safety bar set a firm condition on that speed: no code or content could reach children without explicit human review and approval.

**Options considered.** Super Teacher evaluated AI models from Google Research, Meta, OpenAI and others.

**Method.** The evaluations took place through regular internal hackathons.

**Finding.** Founder Tim Novikoff reported, "According to our engineers, Claude consistently outperformed other models." This is the judgment of Super Teacher's own engineers, and the case study does not name the model versions that were compared.

**Decision.** Novikoff pointed to the vendor as well as the model: "With Anthropic's strong reputation for AI safety and focus on delivering real value over hype, we decided to go all-in with them."

**Effort to adopt.** Getting started with Claude took the team less than a day, according to Novikoff.

**Safeguards kept in place.** Adopting Claude left the review rule intact. Novikoff stated that "No code goes into production without explicit human review and approval." He also said that the company takes no risks with children or with their data and privacy, and that Claude raises the productivity of its engineering team and lesson creators without compromising its commitment to safety and quality.